Each month, Marguerite, who administers AI tooling for a logistics company, checks total Claude spending by hand and worries that the company could overshoot before she notices. She wants one ceiling that covers everybody, plus some warning before it hits.

Her company uses the Claude apps gateway, and Claude Code 2.1.361 (January 6, 2027) added a monthly spend limit for the whole organization to that gateway. The consequence of the limit is broad: once it is reached, Claude stops for everyone in the organization, not only for the heaviest users. She should pick the figure with that in mind.

The same release covered the warning she wanted. Log events say when the organization-wide limit is nearly used up, and also when a group's shared budget is nearly used up. Watching those events gives her time to react before work stops.